**SEP-1613 default dialect rule**

SEP-1613, the Model Context Protocol (MCP) proposal created on 2025-10-06, sets the rule for schemas that do not name their JSON Schema version. A JSON schema embedded in an MCP message MUST conform to JSON Schema 2020-12 when no `$schema` field is present. The `$schema` field is where a schema declares its dialect, that is, the JSON Schema version it follows. SEP-1613 is a Final, historical document, and the current MCP specification governs present requirements.